Nadia, a finance analyst, imports Claude Code Review spending limits into a budget sheet, and one column comes out a hundred times too large.

Two fields in the Claude Compliance API's `claude_code_review_config_updated` activity (`GET /v1/compliance/activities`) use different units and types. `per_review_limit_usd` is a string holding the spend limit per review in US dollars. `repo_monthly_limit_usd_cents` is a number holding the default monthly Code Review spend limit in US cents, so a value of 5000 means $50. Her import should parse the first as dollars and divide the second by 100. The monthly figure is a default that applies to each repository without its own limit, so it is a per-repository amount. When no default is set, `repo_monthly_limit_usd_cents` is absent.